An extra body field can be attached at either of two points when Go code calls the Claude API through the Anthropic Go SDK: as a request option, or on the params struct that describes the request. The request option is `option.WithJSONSet()`. The struct route is a call to `SetExtraFields` on the params. Both concern undocumented parameters in the JSON body; for an undocumented query-string parameter, reach for `option.WithQuery()`.